The social-content-engine skill, from Anthropic's small-business plugin, begins its worked example by having Claude open the existing content calendar. The sample business, the HVAC company Okonkwo Mechanical, has none yet, so Claude says so and settles a posting cadence with the owner before drafting anything. The cadence is sized to capacity. For a four-tech shop with an office manager, Claude calls three posts a week realistic and two comfortable, and proposes to "start at two and add the third once it's sticking."